**Procurement questionnaire: Enterprise Frontier Safeguards (EFS)**

*Platform assessed:* Claude Models on Google Cloud (Anthropic managed)

**Release stage and governing terms.** EFS is in beta. It is available under the customer's agreement with Anthropic, such as the Internal use only terms, the Commercial Terms of Service and the Service Specific Terms.

**Who can obtain it?** Only eligible organizations can. One that Anthropic hasn't approved applies first. An organization with HIPAA readiness turned on is excluded.

**Permitted use.** Use is internal to the organization unless Anthropic approves the company to offer EFS to its customers.

**Known conflicts.** Some Anthropic access programs can't be combined with EFS. The Cyber Verification Program can. The customer lists its programs for the Anthropic account team or Anthropic support.

**Vendor fee.** Anthropic charges none.

**Other spending.** The customer's cloud provider bills for bucket storage, reads, writes and key operations, plus network transfer where it applies. Anthropic's reads and writes come from its own regions, and that can affect transfer costs.

**Prohibited data.** Protected health information (PHI) must not be sent to any workspace that uses EFS. EFS is not a HIPAA-eligible service, and a Business Associate Agreement (BAA) with Anthropic doesn't cover it.

**Are requests and responses stored?** They may be. Once the organization has access, a workspace configured to retain data may keep copies, whether it retains data in Anthropic-managed storage or in the customer's bucket.

**Can the customer read those copies?** Two routes exist: the customer connects **Safety Case and Transcript storage**, or Anthropic flags a copy for the customer's review.

**Does reconfiguring remove them?** No. Copies already kept remain after workspace or organization settings change.